**Q: Which files does `demand-draft` read, and are any mandatory?**

The `demand-draft` skill in Anthropic's claude-for-legal repository loads three files under `~/.claude/plugins/config/claude-for-legal/litigation-legal/`:

- `demand-letters/[slug]/intake.md` is required, and the skill refuses to proceed if it is missing.
- `CLAUDE.md` supplies demand-letter practice (seed-doc paths, insurance-tender timing, the materiality threshold for matter creation) and house style, such as privilege markings. A seed doc is a document that serves as the letter's template.
- `matters/_log.yaml` is checked for existing related matters with the same counterparty, so that a cross-link can be offered.

Tone, compliance period, marking and signer do not come from `CLAUDE.md`; the skill treats them as matter-level.